A developer building an inventory assistant that works in a wholesaler's web dashboard is drawing a data-flow diagram for a new teammate. He needs to fill in two boxes: who performs the clicks, and what Anthropic keeps of the pages that Claude reads.

For the browser use tool on Claude Platform (`browser_toolset_20260801`), both answers follow from its being a client-side tool. Anthropic does not run browser actions, so the clicks happen in the browser automation that his application operates. Anthropic also does not retain page content beyond standard API handling. Page text still reaches the API when his application returns it in a `tool_result`.

The tool is eligible for zero data retention (ZDR). One condition belongs on the diagram: restrictions apply to Covered Models, so he should check whether the model that the assistant uses is one of them.